Your Anthropic account representative can confirm whether your organization has a legacy zero data retention (Legacy ZDR) arrangement for the Claude API. Checking your contract terms answers the same question. The representative is also the person to contact to discuss deletion options for data held by features that are not ZDR eligible, a group that includes the Batch API and the Files API.